**Why an MCP tool's change can happen twice on Amazon Bedrock**

In the Claude Managed Agents beta on Amazon Bedrock, a change made by an MCP tool can be applied two times while the session's events show only one `agent.mcp_tool_use` for it. This can occur when the first call changed something and the MCP server also asked the person to act through an `agent.mcp_elicitation` event. Answering with a `user.mcp_elicitation_response` of type `accept` makes the service rerun the call with identical input, provided the tool and its `mcp_servers` entry are still in place, and the rerun gets no tool-use event of its own.